A furniture marketplace writes product descriptions with Claude on Vertex AI, where its config names a regional endpoint. While preparing a migration, the engineer searches for the equivalent region value on the new platform and can't find one.

None exists. On Claude Models on Google Cloud (Anthropic managed), the Anthropic-operated Claude API reached through a Google Cloud project, Vertex AI's regional and multi-region endpoints have no match. The location, read from `ANTHROPIC_GOOGLE_CLOUD_LOCATION`, defaults to `global` and stays there.

Because of that gap, data-location needs should be checked before the migration begins. The engineer asks why the regional endpoint was chosen and whether anything depends on it. If nothing does, the old region value is dropped and the SDK client builds the endpoint from the project, workspace ID and `global` location. For US-only inference, each request sets `inference_geo: "us"`, which has a 1.1x price multiplier.